Elena's Model Context Protocol (MCP) server has a report tool where callers choose several regions from a fixed set. She has been testing it by typing JSON arrays by hand and miscounting the entries.

The MCP Inspector's TUI client (its terminal interface) builds the input for her. On the Tools tab (`t`), pressing **Enter** on a tool opens a form generated from its input schema. An array-of-choices argument, meaning `type: "array"` with `items.enum`, becomes a multi-select:

1. **Enter** opens it.
2. **Up** and **Down** move between values.
3. **Space** toggles each value.
4. **Enter** saves the selection.

The argument's `minItems` and `maxItems` limits are shown while she edits, and they are checked before the call is sent. Elena can see how many regions are allowed as she toggles them.